**Q: Our organization already set up skills in the Claude web app. My understanding is that they carry over to the Excel and PowerPoint add-ins without being rebuilt. Correct?**

That's correct. Every skill (a saved, repeatable workflow) already set up in Claude through the desktop or web app works inside the Claude for Excel and Claude for PowerPoint add-ins out of the box. This covers both kinds of skill: personal ones and organization-wide ones like yours. Anthropic compares the behavior to MCP (Model Context Protocol) connectors, which work inside the add-ins in the same way.